**Recipe: a badge recognition list from Claude Academy, in Python**

Suppose your company thanks employees each month for finishing Claude Academy courses, Anthropic's courses on using Claude, and gives a special mention to badge earners. Recognizing members who earn a badge is one of the intended uses of the Admin API's enrollments endpoint, along with feeding a learning management system and matching completions to teams or departments. If nobody needs automation, **Org reports** in Claude Academy shows the organization's report with no code.

The endpoint works for Claude Enterprise organizations without HIPAA readiness enabled. This Python script expects an Enterprise Admin API key with the `read:academy` scope in `ANTHROPIC_API_KEY`.

```python
import anthropic

client = anthropic.Anthropic()

enrollments = client.organization.academy.enrollments.list(
    order_by="updated_at", order="asc", limit=1000
)

for enrollment in enrollments:
    if enrollment.actor.type != "user_actor":
        continue
    finished = enrollment.status.type == "completed"
    print(
        enrollment.actor.user_id,
        enrollment.course_id,
        finished,
        enrollment.badge_issued_at,
    )
```

Each enrollment is one member's record in one course, and the script asks it two separate questions. Completion comes from `status.type` being `completed`. The badge, and the time it was issued, comes from `badge_issued_at`, which C# and Go spell `BadgeIssuedAt`, Java `badgeIssuedAt()` and PHP `badgeIssuedAt`.

Keep the two columns apart. A course may have no badge at all, and a badge may be deleted or revoked, so the badge field can't decide who completed a course.

The `continue` line guards against new kinds of actor. Anthropic can add actor types, so `user_id` and `email_address` should be read only after `actor.type` turns out to be `user_actor`.